An IT lead at a market research firm watches two analysts crunch survey files with Claude at the same time. He wonders whether their jobs share a machine, and what happens to that machine when an analyst leaves for lunch.

His company uses the unified Claude experience on a Team plan, which combines chat and Cowork and runs longer tasks in an isolated cloud environment. Each chat that needs such an environment gets its own virtual machine, managed by Anthropic, so the two analysts' chats run on separate machines.

Once a virtual machine has been idle for a few minutes, it is stopped and its disk is saved as an encrypted snapshot. The environment doesn't last indefinitely: it expires 30 days after it was created. That period is counted from creation, not from the most recent activity.